**The Infor M3 time unit for operation times**

The time unit for operation times in Infor M3 is set per work center. Because of that, the Claude for Manufacturing plugin asks the plant for it during onboarding and never assumes one. The answer is recorded under `### ERP scope` in the plant profile. Until it is recorded, the plugin's skills report operation times as read, mark the unit as unconfirmed, and do not cost them.